**Troubleshooting: a Managed Agents session still waits after the Go client reconnects**

*Symptom.* A Go program using the Anthropic SDK's beta sessions API rejoins a Claude Managed Agents session. A tool call remains paused and the agent's work does not move on.

*Background.* A tool call whose evaluated permission is `ask` is paused until the client allows or denies it with a tool confirmation event. While the session waits on the client, it goes idle with the stop reason `requires_action`.

*Check 1: was the `ask` in the history?* The reconnect procedure opens the stream, lists past events to gather their IDs, and then skips those IDs on the live stream. A history loop that only stores IDs never answers anything. Look through the listed events for an `ask` that has neither a confirmation nor a result, and answer it.

*Check 2: does the loop quit on every idle event?* The exit must depend on the stop reason:

```go
case anthropic.BetaManagedAgentsSessionStatusIdleEvent:
    if event.StopReason.Type != "requires_action" {
        break tail
    }
```

Here `tail` labels the `for stream.Next()` loop. On `requires_action`, streaming goes on, and each paused call gets its answer at the event for that call.

*Check 3: is the session tool runner expected to confirm?* The runner, created with `client.Beta.Sessions.Events.NewToolRunner`, executes custom tool calls that are allowed, returns their results and reconnects. Confirmations are outside its job, and so is displaying the agent's messages. An event loop of your own has to run alongside it and keep its `ask` branch, while the execution of the tool stays with the runner.